**Q: I'm planning a trip and I always end up with thirty browser tabs open comparing fares and hotel prices. Is there anything in the Claude marketplace meant for that?**

Yes, there is a plugin called eDreams, listed at claude.com/marketplace/plugins/edreams under the tagline "Find flights and hotels." The eDreams listing describes your situation closely: it opens with "Skip the hassle of comparing dozens of tabs." According to that listing, eDreams helps you search and compare flights and hotels in one place, and you do it through a simple conversation instead of moving between browser tabs. That description is the listing's own claim about the plugin. The listing page also has an "Add to Claude" link.